An in-house patent counsel spends his mornings jumping between four jobs: finding patents close to a new idea, reading a competitor's claims, checking academic papers, and retrieving patents his company has already saved. He wonders whether one assistant could cover all four, and whether he could tell what it was doing.

The Patlytics connector, listed as a plugin in the Claude marketplace, covers each of them. A user can describe an invention in plain prose and get the most relevant patents, look up any patent's claims, search the scientific literature, and pull their own organization's saved patents. On the question of visibility, the Patlytics listing says all of this happens through "structured, predictable tools (not a black box)." He would sign in with his own Patlytics account, since access is for existing Patlytics users.